Before every click, a dog-show entry helper takes a picture of the page so that Claude can work out where a link is. The developer would like a way to point at links and buttons directly.

The `read_page` member of Claude's browser use tool (`browser_toolset_20260801`) provides it. The application's executor, the code driving the browser, answers that call with text in which elements carry bracketed references. A Python stub shows the format:

```python
def read_page():
    return 'link "Docs" [ref_1]\nbutton "Search" [ref_2]'
```

After reading such a result, `claude-opus-5-6` can use a reference as a click target in a later call:

```json
{ "target": { "type": "ref", "ref": "ref_2" } }
```

That `left_click` input selects the "Search" button without locating it in a screenshot first. Text supplied by a page remains untrusted input.